**Same error type, different fate for scripts**

Two `session.error` events can carry the same retry type and still treat scripts in opposite ways. With async tools in Claude Managed Agents (beta), one may be a stop, after which scripts can stay open, while the other isn't a stop at all and makes the server end the thread's scripts and close their calls. The shared type is `exhausted`, found in the event's `retry_status` field (`RetryStatus` for C# and Go, `retryStatus` for Java and PHP). An event with that type is called an `exhausted` error.